Results from the support-desk example can be given directly to `/claude-api hillclimb`, the Claude Code command used to tune a skill or tool description, and its report works on them too. The reason is a shared format: the example's eval runner writes its results in the layout used by `/claude-api build-eval`, the command for building or extending an eval. The support-desk example is part of Anthropic's single agent loop kit, in the GitHub repository anthropics/single-agent-loop-kit.